### Where does batch data go once EFS is on?

*We connected our own bucket, so I expect batch prompts and responses to live there. Or do batches even run?*

The answer turns on whether your organization has Legacy Zero Data Retention (ZDR). For a Claude Platform workspace with Enterprise Frontier Safeguards (EFS) on:

| Organization | What happens to batches |
| --- | --- |
| Has Legacy ZDR | The workspace refuses new batches. |
| Doesn't have Legacy ZDR | Anthropic stores the batches' prompts and responses outside your bucket. |

Your expectation doesn't hold in either case. With Legacy ZDR, no new batch is accepted in that workspace. Without it, the prompts and responses are kept somewhere other than the bucket that you attached. Find out which case applies to your organization before routing batch jobs to the EFS workspace.